To get quicker responses from Claude Opus 5.5 or Claude Fable 5.2 by paying more, you can buy up to 2.5x higher output tokens per second at double the standard token prices. The Claude Platform calls this fast mode, and a request enables it with `speed: "fast"`. Keep one speed for the whole conversation if prompt caching matters to you, since a mid-conversation switch results in a cache miss.